# Where should a twenty-minute job run?

An agent in Claude Managed Agents needs a video transcoded, which takes about twenty minutes. The session uses async tools (beta, header `managed-agents-2026-04-01`), so a script makes the call. Four options are worth comparing.

**One foreground `bash` call.** This does not fit, because `bash` gets about 5 minutes. Long calls also hold up neighbors in a cloud environment, where a thread's scripts share one shell and the server can delay a `bash` call until the running one ends, even across scripts. A call waiting for your confirmation is the exception: it leaves the shell free, so later calls can go first. In a self-hosted sandbox, several `bash` calls can be open at once, with the worker assigning shells.

**A background process in a cloud environment.** It can outlast the timeout of the call that launched it, and an interrupt too. However, it does not keep the thread `running`, and it can stop when the sandbox goes a few minutes without calls. An open script does not prevent that.

**A tool run by an SDK helper.** For tools other than `bash` and MCP tools, `EnvironmentWorker` and the session tool runner apply 325 seconds in the latest SDK version, which is too short.

**A custom tool that your code answers directly.** Without either helper, the call has no time limit of its own, so your service can reply when the transcode finishes. The cost is that the server can delay other calls while this one waits on you.

Whichever option you pick, a call may start late. Delays can also occur while other calls run, or while the agent responds, lists the thread's scripts, or ends one. At a rate limit on your organization's sessions, the call is retried later and the thread does nothing else meanwhile.